**I review eval methodology and want to check the statistics behind the heat-tinted cells in a hillclimb report. Where do the numbers live?**

They are in `Variant.paired` in the `hillclimb/v2` `state.json`, shaped `{ [split]: { [metric_id]: PairedDelta } }`. For each split and criterion it holds the paired per-case delta against the baseline:

```ts
{
  mean:  number,
  ci_lo: number, ci_hi: number,
  n:     number,
  significant: boolean,
}
```

`significant` is true when the confidence interval excludes zero, and `n` counts the cases present in both variants. The renderer uses `.significant` to gate the tinting, so a delta within noise leaves its cell neutral. The numbers stay in `paired` for audit whether or not the cell is tinted.